Customers of an inventory software vendor each run the product on their own preferred cloud: some on AWS, some on Google Cloud, some with Microsoft. The vendor is adding stock-alert messages in French, Hindi and Japanese and fears maintaining a table of which customers can get which languages.

No such table is needed if the feature uses the Messages API. Through that API, Claude's multilingual support has the status Available, for all models, on seven platforms:

- Claude API
- Claude Platform on AWS
- Amazon Bedrock
- Amazon Bedrock (bedrock-runtime)
- Claude Models on Google Cloud (Anthropic managed)
- Claude Models on Google Cloud (Google managed)
- Microsoft Foundry

The support is always on for the Messages API. For each customer, the vendor interpolates the chosen language into the system prompt instead of leaving Claude to infer it from the message.